**Q: I'm new to the Prior Authorization Review skill in Anthropic's healthcare repo. If I jump straight to the decision step without an assessment, I assume it just builds one for me on the spot. Right?**

No. Subskill 2 (Decision & Notification) of the Prior Authorization Review skill in anthropics/healthcare depends on `waypoints/assessment.json`, the consolidated assessment produced by Subskill 1. When that file is missing, the subskill's error handling tells Claude to display this message:

```
Assessment file not found - Subskill 1 must be completed first. Return to main menu.
```

The remedy is the one that the message names: complete Subskill 1 first. Subskill 2 loads the assessment and its recommendation before it generates a decision or a provider letter.